Two colleagues at a translation agency each wrote Java code that walks through every uploaded file. One paged by hand, remembering the last ID he had seen; the other let the SDK page for her. After an upgrade, only his code breaks.

Version 2.59.0 (2026-08-27) of the Anthropic Java SDK changed pagination in the beta Files service. `client.beta().files().list()` began returning a `FileListPage` over a `FileListPageResponse` with `data()` and `nextPage()`, and `FileListParams` began paginating with `page()` and `ids()`. These replaced `hasMore()`, `firstId()` and `lastId()`, which had been on both the page and the response, along with `beforeId()` and `afterId()`. Her code survived because `autoPager()` was unchanged.

He can port his loop to `nextPage()` and `page()`, or switch to the automatic pager:

```java
FileListPage page = client.beta().files().list();
page.autoPager();
```